Being present in `messages` and being delivered to the model are separate things for one-turn system instructions in the Claude Messages API. A log of the request body can show a `role: "system"` entry with `clear_at: "next_user_message"` whose text the model did not get, because a user message follows it. Such an entry is called cleared. While no user message follows it and its text does reach the model, it is said to render. Both words belong to turn-scoped system messages, a beta enabled by the `mid-conversation-system-clear-at-2026-08-21` header.